**New to this. Could someone show me a complete curl command for listing my environments, including how the key gets sent?**

Here is the documented request for the beta List Environments method of the Claude API, `GET /v1/environments`:

```bash
curl https://api.anthropic.com/v1/environments \
    -H 'anthropic-version: 2026-10-21' \
    -H 'anthropic-beta: managed-agents-2026-04-01' \
    -H "Authorization: Bearer $ANTHROPIC_API_KEY"
```

Your API key, read from the `ANTHROPIC_API_KEY` shell variable, travels as a bearer token in the `Authorization` header. The `anthropic-beta` line carries the Managed Agents beta value `managed-agents-2026-04-01`, and `anthropic-version` is set to `2026-10-21`. A successful call returns status 200 with a `data` array of environments and a `next_page` token. Claude Platform on AWS and Google Cloud (Anthropic managed) use different URLs and credentials.